`requestOptions: ['transporter' => $httpClient]` is the Anthropic PHP SDK's setting for replacing the HTTP client, the component that sends the SDK's requests. Here `$httpClient` holds your own client, and you pass the setting when you create the SDK client.

```php
requestOptions: ['transporter' => $httpClient]
```

C# does the same job with `HttpClient`, and Go does it with `option.WithHTTPClient()`, both also at client creation. Ruby is left out of HTTP client replacement; its constructor, `Anthropic::Client.new`, takes a `proxy` option.